Replies in a pizza-ordering chatbot on Claude Sonnet 4.6 arrive more slowly than the developer expected, and the request sets nothing about how hard the model should work. With no value, the Claude Messages API applies the model's default effort level, and Claude Sonnet 4.6 defaults to `high`. Effort controls how many tokens Claude spends on a response. It should be set explicitly, because the default differs by model and the right starting point depends on both model and workload. For Claude Sonnet 4.6, `medium` is recommended for most applications, and `low` suits latency-sensitive chat. With the Python SDK:

```python
client = anthropic.Anthropic()

response = client.messages.create(
    model="claude-sonnet-4-6",
    max_tokens=4096,
    messages=[{"role": "user", "content": "Which toppings go with pesto?"}],
    output_config={"effort": "low"},
)
```